**Q: Some of my sessions need different MCP servers and hooks than others. Can I prewarm one generic process in the TypeScript Agent SDK and set those when I claim it?**

No, those settings are fixed when the spare starts. With the alpha `prewarm()` function (v0.3.282 or later), a spare is a Claude Code process waiting to be bound to a session by `claim()`. Options such as `mcpServers`, `hooks`, `canUseTool`, `settingSources`, and `plugins` keep the values you gave to `prewarm()`, and a claim can't change them. A claim can still supply the prompt and the working directory through `cwd`.

When sessions need different values for the fixed options, keep a separate spare for each set of values and claim the one that matches. Each waiting spare uses roughly 230 to 260 MB of memory.